**How does strict mode interact with server tools and MCP tools when Claude's call doesn't fit the schema?**

Two rules apply on the Claude API. First, a server tool marked strict (`strict: true`) runs only on a call that matches. Code execution is the exception to that rule, so don't count on strict mode to block it.

Second, there is a separate effect in requests that Inference hooks govern. There, a mismatched strict call, one that fails its schema or names a client tool absent from the request, can make the response stop with `schema_enforcement_failed` instead of running server tools or MCP tools. When you see that stop reason, throw the response away and don't execute any tool calls it contains.